A pull request for a car-wash booking system touches one line and is titled "move Claude's calculator off the old Python-only setup." The reviewer suspects that such a small diff must be missing something.

On the request side it is complete. Migrating off the legacy code execution tool in the Claude API means changing the tool's `type`:

```diff
- "type": "code_execution_20250522"
+ "type": "code_execution_20250825"
```

The reviewer's suspicion belongs on the response side. If the booking system parses responses programmatically, for example to pull a computed occupancy figure out of a result block, that handling has to be reviewed as part of the upgrade. The API no longer sends the earlier Python blocks (`code_execution_result`) and instead returns new types for Bash and file operations: `bash_code_execution_result` and `text_editor_code_execution_*_result`. A useful review step is searching the codebase for the old block name before approving.